A property management app lets Claude pay contractors. Its `pay_contractor` tool accepts a payee and an account as free text, which Claude copies from invoices. The app also uses async tools on the Claude Messages API, where a slow call is answered with `status: "running"` and its result follows later.

A forged invoice could put an attacker's account into that call. The values for a risky step should come from the application's own records instead of straight from Claude's call. One way is to change the tool so that it takes a contractor ID, and the function behind it looks up the payee. The other way is to keep the argument and check it against a list that the application maintains. Both methods apply equally to a shipping address or a destination URL.